A test on your GitHub pull request has failed and Claude Code's agent announced that it would push a fix, yet no new commit has appeared on the branch. The agent may be holding the push on purpose, and checks that haven't finished running are one possible reason. Read the pull request's comments, because a wait of this kind is announced there by PR Steward.